Sign-off on a modernized module stays with a human even when the module passes verification. A named person signs the file `analysis/$system/VERIFICATION.md` (with `$system` standing for the system's name), because a passing verdict counts as evidence and does not amount to approval. After the signature, work moves to the brief's next module or to `/code-modernization:modernize-harden $system`. This is how a PROVEN verdict is handled by `modernize-verify`, the verification command in the Code Modernization plugin for Claude Code.